Dmitri, finance lead at an animal rescue, wants only his three bookkeepers to reach the finance system through Claude. Whether the account can enforce that depends on the plan.

On the Claude Team plan, a connector (the link between Claude and another system) is available to all staff once it is added to the organization. Limiting who uses it is therefore only a policy rule: the organization writes the limit into its AI use policy, and no setting backs it per person. What the connector may do can still be restricted organization-wide under Organization settings > Connectors.

On Claude Enterprise the limit can be a setting. Custom roles grant connectors, or individual actions within them, to specific groups, so the finance connector could be granted to the bookkeepers' group.